Writing his first instruction package for Claude, a freelance developer is unsure what belongs at the very top of the file. He opens the applying-brand-guidelines example skill in the anthropics/claude-cookbooks repository to see a complete one. A skill is a package of instructions, code and resources that Claude loads for a specific task.

Its SKILL.md begins with YAML frontmatter, a block of fields set between two `---` lines. The block holds two fields, `name` and `description`:

```markdown
---
name: applying-brand-guidelines
description: This skill applies consistent corporate branding and styling to all generated documents including colors, fonts, layouts, and messaging
---

# Corporate Brand Guidelines Skill
```

The `name` field gives the skill's identifier, and the `description` states in one sentence what the skill does. After the closing `---`, the file switches to ordinary Markdown, and the brand instructions themselves follow under headings.